**Our built-in browser policy is `block`, and I count on `allowedEgressHosts` to keep sites closed. Anything to check before updating Claude Desktop?**

Yes, review `builtinBrowserAllowedDomains` first. Claude Desktop v20.12914.0 (2026-12-31) changed the built-in browser in third-party (3P) deployments where `builtinBrowserDefaultDomainPolicy` is `block`. Since that version, Claude can open sites in `builtinBrowserAllowedDomains` even if `allowedEgressHosts` leaves them out. Omitting a site from the egress list no longer keeps it closed when the allowed domains include it.

For any site that should stay closed, you have two options: remove it from `builtinBrowserAllowedDomains`, or add it to `builtinBrowserBlockedDomains`. Make the change before devices update.